# Time filters in the Compliance API

A time filter in the Claude Compliance API has three parts that can each go wrong: its name, its value, and its relation to the other bound.

The name joins a field and a comparison with a dot, giving `created_at.gte` or `created_at.lt`. Brackets in other Compliance API names mark an array filter, as in `activity_types[]`. The Safety Cases API departs from the dot convention and writes ranges as `updated_at[gte]`. Pagination uses separate parameters, `after_id`, `before_id`, or `page`, according to the endpoint.

The value of a `created_at.*` or `updated_at.*` filter should be an RFC 3339 timestamp with an explicit UTC offset. Both `2024-03-01T00:00:00Z` and `2024-03-01T00:00:00+00:00` qualify. Text that cannot be parsed as a date or timestamp returns a 400 `invalid_request_error`:

```text
created_at.gte: Input should be a valid datetime or date, invalid character in year
```

That message follows the general pattern for failed values: the parameter name comes first and the broken constraint second. Array parameters add the element's position, as in `activity_types[].0: Input is not one of the permitted values.`

The list of local sessions (sessions that run on users' machines), `GET /v1/compliance/apps/sessions/local`, adds two checks. It refuses a timestamp with no offset, answering `created_at.gte: Input should have timezone info`. It also compares bounds when both are present: the upper one (`created_at.lt` or `created_at.lte`) must fall after the lower one (`created_at.gte` or `created_at.gt`). Identical timestamps pass only when `created_at.gte` is paired with `created_at.lte`. A reversed pair of that kind returns `created_at.lte must be at or after created_at.gte.` Send a later upper bound or leave one bound out.